Several people at a health system's network office have asked Renée for a way to check US provider numbers from inside Claude. She is the organization owner of their Claude Team plan and wants to make the capability available to the team.

The NPI Registry connector is what they need. It lets Claude validate, look up and search providers by National Provider Identifier (NPI) in the CMS NPPES registry. On Team and Enterprise plans, an organization owner adds it in four steps:

1. Navigate to Admin settings > Connectors.
2. Click "Browse connectors".
3. Click "NPI Registry".
4. Click "Add to your team".

These steps are for organization owners such as Renée. The path for an individual Claude user is different: Settings > Connectors, find "NPI Registry", and click "Connect".